A language-tutoring service streams Claude's corrections to learners from a Rust server. Its developer is looping over stream events and wants only the new words from each one, to forward to the learner's screen. The Claude API Rust SDK gives stream events a `text_delta()` method. A text delta is an incremental piece of the response text, and the method returns it as an optional value, so the code unwraps it with `if let`:

```rust
let mut stream = client.messages().create_stream(params).accumulate().await?;
while let Some(event) = stream.try_next().await? {
    if let Some(text) = event.text_delta() {
        print!("{text}");
    }
}
```

When `event.text_delta()` yields `Some(text)`, the block runs with that fragment. When it yields nothing, the event is passed over and the loop moves on. The tutoring server would replace the `print!` line with its own code for sending the fragment to the learner.